**Claude Opus 5.6 ignores my handoff note in a system message**

*I drop decisions and handoff notes into a `role: "system"` message partway through a session. Claude Opus 5.6 sometimes carries on as though they weren't there. Any fix?*

Add a lead-in line. Claude Opus 5.6 might disregard text like a decision or handoff note in a mid-conversation system message when nothing introduces it. The opener depends on where the text comes from:

- For text from your application: "This app received the following while you were working."
- For the end user's own words: "The user sent the following message while you were working."

Put that line first in the message's `content`, then follow it with the note itself in your Messages API request.